A chartered accountant looks after the books of a florist, a garage, two restaurants and many other small businesses. At month end he moves from one client's file to the next, and an assistant limited to a single company would be of little use to him.

The Pennylane connector for Claude covers this case: accounting-firm users can work across every client company in their portfolio. Pennylane is an accounting and financial management platform used both by SMEs and by the accounting firms that serve them. The accountant can ask Claude about the garage's trial balance and then about the florist's VAT returns. The usual conditions hold throughout. Claude's access is read-only, it is limited to paid plans (Essentiel and above), and it follows the permissions that the accountant already has in Pennylane.